Elena, a data engineer at an online retailer, swapped customer names for codes in a reporting table and asks her in-house lawyer whether the table has stopped being about people. The use-case-triage skill in the privacy-legal plugin, from Anthropic's claude-for-legal repository, takes a direct position: "Pseudonymized data is still personal data under GDPR." The skill determines whether a processing activity needs a privacy assessment or can proceed, and this statement belongs to its handling of anonymization claims. When someone calls data anonymized, Claude is told not to grant PROCEED automatically but to ask how the anonymization was done and whether re-identification is realistically possible given the data set. If the answer turns out to be pseudonymization, the skill's position is that GDPR still treats the data as personal. Elena's lawyer verifies the draft output and makes the decision.